Retrying with longer and longer waits hasn't helped a farm equipment dealer's integration script. It is trying to store the secret for a new parts supplier so that Claude can use it, and every attempt ends the same way:

```text
the bundle holds as many credentials as it can
```

Waiting isn't the fix. The Claude Tag API returns this as `credential_limit_exceeded`, with status `400`, when the Bundle (the object that holds the credentials) is at its credential limit.

The developer has two options. He can delete a credential first, keeping in mind that a deletion can't be undone and that a read-only credential is changed in claude.ai instead. Or he can add the new credential to another Bundle. The API is in beta for Claude Enterprise organizations only and requires `anthropic-beta: experimental-claude-tag-2026-10-21`.